An expense-tracking service in Java gives Claude a tool for filing receipts. The developer wants calls to that tool held strictly to the input shape she defined, and she has started moving the whole service to beta classes on the guess that this option lives there.

Strict tool use is the Claude API feature in question, and the move is unnecessary. In the Java SDK, strict tool use is non-beta, so the service keeps calling `client.messages()`. The key types are `Tool`, which represents the receipt tool, and `Tool.InputSchema`, which describes its input.

Non-beta types live in `com.anthropic.models.messages`, so she imports `Tool` and `MessageCreateParams` from there. The `BetaTool*` classes and the second `MessageCreateParams` in `com.anthropic.models.beta.messages` belong to `client.beta().messages()` and are not needed for this feature.